**Why a bootstrap script needs an OAuth token halfway through**

Consider a Python script that uses the Admin API to inspect an Anthropic organization and then prepare workload identity federation (WIF), in which an outside workload such as a GitHub Actions job exchanges its own token to act as a service account. The script opens with an ordinary read:

```python
org = client.beta.organization.retrieve()
```

An Admin API key (`sk-ant-admin...`) in `ANTHROPIC_API_KEY` covers most endpoints. Service accounts, federation issuers and federation rules are the exception that matters here: they reject API keys and need an `org:admin` OAuth token, read from `ANTHROPIC_AUTH_TOKEN`. The next two calls belong to that group.

```python
sa = client.beta.organization.service_accounts.create(name="inference-worker", organization_role="developer")
issuer = client.beta.organization.federation.issuers.create(
    name="github-actions",
    issuer_url="https://token.actions.githubusercontent.com",
    jwks={"type": "discovery"},
)
```

The service account is the identity that the rule will target. The issuer describes GitHub Actions as the origin of tokens, using a `name`, GitHub's issuer URL and a `jwks` setting of type `"discovery"`.

A rule then joins the pair, so both must exist first. In `client.beta.organization.federation.rules.create`, these two arguments make the links, alongside `name`, `match`, `workspace_id`, `oauth_scope` and `token_lifetime_seconds`:

```python
issuer_id=issuer.id,
target={"type": "service_account", "service_account_id": sa.id},
```

Creating the rule needs the OAuth token too.

Setting both environment variables does not give the script both credentials. When both are present, the SDK and the `ant` CLI use the API key, which the federation endpoints refuse. Run the WIF portion with only `ANTHROPIC_AUTH_TOKEN` set.